**I used "Delete what Claude has learned about my writing" in Claude for Outlook, but the summary of my draft preferences is still sitting in my Instructions field. Why?**

The likely cause is that the summary was edited. That option, found under "Writing style" in the add-in's settings, removes the draft preferences summary from the Instructions field unless one of these applies: its marker lines have been edited, the summary's opening words have been edited, or a line has been added between them. In those cases the summary stays in the field.

The same option also removes the writing-style note that add-in versions from April 13 to 17, 2026 added to the Instructions field. Anything else between that note's marker lines is removed along with it.